**I thought a Bedrock model ID works on any Amazon Bedrock endpoint. Can't my `bedrock-mantle` app just send `global.anthropic.claude-opus-5-6`?**

That ID for Claude Opus 5.6 belongs to a specific endpoint, `bedrock-runtime`, the one behind the `InvokeModel` and `Converse` APIs. Its `global` prefix lets AWS route requests worldwide.

For an app on `bedrock-mantle`, go in this order:

1. Look at the supported models for `bedrock-mantle`.
2. If Claude Opus 5.6 is absent from that list, plan to call `bedrock-runtime` instead.
3. Before changing endpoints, confirm support for each feature your app depends on. Token counting is one example to verify.
4. Send `global.anthropic.claude-opus-5-6` on `bedrock-runtime`.